Searching for a Claude model to power a stage-lighting cue assistant, a theater technician finds exactly one result for it. A colleague had said the model could run on either Azure or Anthropic infrastructure, so the technician assumes a second listing is hidden or missing from the account.

Nothing is missing. The Microsoft Foundry model catalog, opened in the new portal (**New Foundry** toggle on) through **Discover** and then **Models**, lists each Claude model once, however many hosting options it supports. Hosted on Azure and Hosted on Anthropic are not separate catalog items.

The choice comes later, during deployment. From the model card, the technician selects **Deploy**, then **Custom settings**, expands **Model version settings**, and picks the version in the **Model version** dropdown whose label names the desired hosting option.